**Beta header names for preserved thinking across platforms**

The beta headers related to preserved thinking have the same names on every platform that offers those betas. Availability is a separate matter: each beta's own page lists its platforms, so the controls cannot be taken for granted, and for an unlisted platform its own documentation should be read first. The check itself, which requires replayed thinking blocks on models such as Claude Fable 5.2 to match the conversation that produced them, runs on Amazon Bedrock, Claude Platform on AWS, Google Cloud and Microsoft Foundry as well as the Claude API.